Context retention means maintaining the context of a conversation when a user navigates away and later returns. For a Claude support chatbot deployed behind an HTTP service, it is one of the characteristics that the service could have, together with caching and Server-Sent Events (SSE). It is important because it gives conversations continuity.